# How to define a custom tool in the Claude Messages API

A custom tool is described to the Claude Messages API with a `Tool` object. The example below defines a hypothetical order lookup.

```json
{
  "type": "custom",
  "name": "get_order_status",
  "description": "Looks up one order by its order_id and returns its shipping status. Pass the id exactly as the customer gave it.",
  "input_schema": {
    "type": "object",
    "properties": {"order_id": {"type": "string"}},
    "required": ["order_id"]
  },
  "strict": true,
  "eager_input_streaming": false
}
```

1. **Pick a name.** The model calls the tool by `name`, and the same name appears in `tool_use` blocks. It must be 1 to 128 characters long and match `^[a-zA-Z0-9_-]{1,128}$`. The `type` field is optional and may be `"custom"` or null.
2. **Write the schema.** `input_schema` is a JSON schema that sets the shape of the `input` your tool accepts and the model will produce. It needs `type: "object"`, while `properties` and `required` are optional.
3. **Describe the tool fully.** `description` is optional, but Anthropic's reference advises making it as detailed as possible, on the grounds that more information about the tool and its use leads to better performance. Plain language can reinforce the important parts of the schema.
4. **Decide on validation.** With the optional boolean `strict` set to true, schema validation on tool names and inputs is guaranteed.
5. **Choose streaming behavior.** Setting `eager_input_streaming` to true streams input parameters incrementally as they are generated and infers types on the fly, so the full JSON output is not buffered. False, as in the example, disables streaming for this tool even when the fine-grained-tool-streaming beta is active. Null is the default and follows the beta headers.
6. **Add extras if needed.** `input_examples` takes an array of maps, and `cache_control` (a `CacheControlEphemeral`) creates a cache control breakpoint.